A smart report in Claude Enterprise shows what a team gets done with Claude and what that work costs, and it also lets certain admins change a limit. If a spend limit is holding someone back, admins who have billing permission can raise it directly from the report. Anthropic described this option in its October 28, 2026 article on smart reports.